**Outgrowing the SDK's automatic loop**

A game studio's build assistant relies on the tool runner in a Claude SDK to handle its tool calls. It works well for quick actions such as listing assets. Now the developer wants Claude to start a lengthy lighting bake and keep answering artists' questions until the bake's output is ready.

Async tools fit that goal, but the SDK tool runner isn't available with them. The assistant needs its own async tool loop that calls the Messages API directly.

Two placement details matter when writing the loop. The wait tool should be declared on the first request, since adding it later changes `tools` and invalidates the prompt cache. A late result, such as the bake output delivered after the conversation has moved on, goes at the end of `messages`, where it usually leaves cached content unchanged.